# The structure of "Model Context Protocol: Advanced Topics" on Claude Academy

Claude Academy offers a course on the Model Context Protocol (MCP), an open standard, under the title "Model Context Protocol: Advanced Topics". The course has 11 lessons, and its outline is divided into three sections: "Core MCP features", "Transports and communication", and "Assessment and next steps".

## Core MCP features

The opening section treats three topics: sampling, log and progress notifications, and roots. It follows a paired pattern, in which each topic lesson comes first and a walkthrough lesson on the same topic comes directly after it. The three pairs make six lessons:

- "Sampling" and "Sampling walkthrough"
- "Log and progress notifications" and "Notifications walkthrough"
- "Roots" and "Roots walkthrough"

## Transports and communication

Five lessons make up the middle section of the course. In outline order, they are:

1. "JSON message types"
2. "The STDIO transport"
3. "The StreamableHTTP transport"
4. "StreamableHTTP in depth"
5. "State and the StreamableHTTP transport"

None of these five titles is a walkthrough, so the paired pattern belongs to the first section of the course. Added to the six lessons on core features, the five lessons on transports and communication bring the count to 11.

## Assessment and next steps

The last part of "Model Context Protocol: Advanced Topics" holds a quiz named "Assessment on MCP concepts", which closes the course. Claude Academy also offers a completion badge for this course.